**I reached a helpline through Claude's banner. Can they also sort out a billing problem on my account?**

They can't. Crisis helplines, Koko (the nonprofit that provides the safety plan tool), and Anthropic are separate organizations. Helpline responders are not Anthropic employees, and Koko is not part of Anthropic, so neither can address questions about Claude, your account, technical issues, or billing. Helpline responders specialize in emotional and mental health support. For anything related to Claude or your Anthropic account, visit the support center at support.claude.com, or check your account settings for help options with account questions. To flag a concern about something Claude said, use the thumbs down button, which is available on any Claude response.